Asking for a "client statement" or a "performance report" matches the triggers of a reporting skill in the meeting-prep-agent plugin of Anthropic's anthropics/financial-services repository. Three other phrases do the same: "generate reports", "client report" and "quarterly report for [client]". All five are declared in the description of client-report, the skill that produces client-facing performance reports.